quote-build, the quoting skill of Claude for Manufacturing, directs Claude to read four commercial terms on the intake form: payment, freight, packaging and liability. A term the form states goes into the quote as given. When a term is null, Claude quotes against the plant's standard for it, names that assumption on the exclusions list, and keeps the row in the missing register instead of filling it in silently. If the `customer-inquiry-intake` skill flagged a stated term as clashing with the plant's standard, that flag is also carried onto the exclusions list.